A language-tutoring app has one Spanish conversation agent shared by all learners. A teacher asks for a single exam-practice run with stricter instructions. The developer's workaround is to edit the shared agent's prompt, run the exercise, and edit it back.

Claude Managed Agents (beta, under `client.beta` in the Anthropic TypeScript SDK) offers a cleaner route. The `model`, `system` and `tools` settings are defined on the agent object, through `client.beta.agents.create`, and ordinary sessions point to that agent by ID. A session can also override any of those three for itself alone, by using the `agent_with_overrides` form of the `agent` field in `client.beta.sessions.create`.

For the exam run, the developer starts one session with that form and supplies the stricter `system` prompt. The override lasts for that session only, so other learners' sessions are unaffected. An existing agent is still required, since every session needs one.